**We only want to run a short pilot of Claude in Microsoft Foundry. Do we have to commit to a block of consumption units to get going?**

You don't. Claude Consumption Units (CCUs) are the unit in which Claude usage on Microsoft Foundry is denominated, and they are not prepaid credits. No CCU balance exists to load, and no CCU commitment has to be made. Payment follows use: consumption is invoiced monthly in arrears, meaning that the charge arrives on your Azure bill after the usage has happened. To keep an eye on a pilot's spend before that invoice comes, Azure Cost Management lets you monitor and forecast costs associated with Claude usage.